A developer has deferred the definitions for three integrations and wants Claude to know which areas the catalog covers. A line in the system prompt handles this by naming the categories rather than each tool: "You can search for tools to interact with Slack, GitHub, and Jira." An application with other integrations would list its own categories in the same place. Adding such a section is a recommended way to optimize the Claude API tool search tool, which finds and loads tools on demand.